Cost reconciliation is a finance use of the Usage and Cost API, the legacy Claude Platform API supported for Claude Console organizations. The term means matching a company's internal records with Anthropic billing. Finance and accounting teams draw on the organization's historical usage and cost data, which the API provides programmatically through `/v1/organizations/usage_report/messages` and `/v1/organizations/cost_report`. Calls need Admin API credentials.